A company offering zero data retention (ZDR) to its customers from several Claude organizations may be able to accept Anthropic's terms a single time. The admin has to do so in an organization on the Claude API, and the acceptance then extends to the organizations whose setting is **Customer use**, leaving out any that are HIPAA-ready. This one-time acceptance depends on the organizations being linked in the Verification Portal.